A cosmetics brand on Claude Enterprise has run its product-launch work in claude.ai projects since spring. In autumn, a developer plans to label them all at once and then produce a year-to-date bill for each product line.

The labels are project tags. Each has a tag key, such as `cost_code`, and a value, such as `CC-4410`, and they are set on projects in claude.ai or through the Admin API. The retroactive bill won't work, though. The Usage and Cost Analytics API's beta reports by project tag attribute usage to whatever value the project had at the moment the usage occurred. Spring and summer activity happened with no value, so it stays under `null` after the tags are added.

Grouping those months by `claude_project_id` still gives a total per project. For future launches, the developer tags each project before work in it starts.